Leila is on Claude Pro. On Monday, Claude Code finished its current step after her five-hour session limit ran out. On Thursday it didn't, while her coworker on Max says it happens for him repeatedly.

Both are seeing the Claude Code wrap-up allowance, a small, capped extension that lets Claude Code finish a step already in progress when the five-hour session limit is hit. How often it applies depends on the plan:

- Pro: up to once per weekly usage period, which explains Leila's Thursday.
- Max: each time a five-hour session limit is reached, within the weekly limit.
- Verified Ultra: it doesn't apply, because these accounts have no five-hour limit.
- Ultra with a temporary limit: it works as on Max until that limit is removed.

The allowance is rolling out gradually, so not every account has it yet.